**I sent Anthropic a copyright notice about a Claude user. What happens now? Will I hear anything back?**

Where possible, yes. After you file a copyright infringement notice, Anthropic does three things where it can: it confirms that it received the notice, it reviews the notice, and it tells you what it decided. The "where possible" condition applies to these steps, so they are not promised in every single case. Keep the decision notice when it arrives, because if you disagree with Anthropic's decision, that notice explains the review options available to you.